Kwame wants to join a live conversation about the Model Context Protocol (MCP) project's shared automation. He searched for a weekly recurring call to add to his calendar and found none, so he wonders where the people involved actually talk.

For the MCP Infrastructure Working Group, coordination starts in the Infrastructure Working Group discussion on MCP's Discord, which is the place for Kwame to begin. A fixed weekly slot is missing because the group's working sessions are initially held as needed, with their duration still to be agreed. These sessions review priorities, designs and ongoing work. Meetings will be published at meet.modelcontextprotocol.io, and links to the Infrastructure WG channel and meeting notes will be added to the charter once confirmed. The MCP Working and Interest Groups governance rules apply to the group.